After adding a promotions capability to a craft beer distributor's merchant assistant, a developer noticed a few new test cases in the project and assumed that testing was finished. A colleague then asked how those tests would run in CI.

Two commands in the Claude Code plugin of Claude for commerce, the open-source blueprint for shopping and merchant agents, produce eval material, and their scope differs. The developer had run `/add-commerce-flow`, which adds one flow to an existing agent. Besides copying the flow's skill and wiring its tools, it writes the first eval cases for that one flow.

The suite itself comes from `/author-commerce-evals`. That command builds the runner, the first cases against your own catalog, and a replay gate for CI. To answer the colleague's question, the developer runs `/author-commerce-evals`.